Two descriptions of the same data live in one repository for a used-bicycle marketplace. A Rust struct holds a listing's brand, frame size and condition, and a hand-typed JSON document tells Claude what shape its answer should take. Last week a field was renamed in the struct and nobody updated the JSON.

The hand-typed document is a JSON schema, a description of the fields and types in a piece of JSON, and the team uses it with structured outputs on the Claude API. The Anthropic Rust SDK can derive that schema from the Rust types, which leaves the struct as the only definition to edit. The capability comes with the `schemars` Cargo feature, an optional part of the `anthropic` crate:

```bash
cargo add anthropic --features schemars
```

The Rust SDK is in beta, and minor releases before version 1.0 can include breaking changes.